**One entry format for listed and individually fetched MCP skills**

Whether an MCP host enumerates a server's Agent Skills or asks for just one, it receives entries with the same three fields, `uri`, `frontmatter` and `resources`, governed by the same rules. For a single skill, that entry arrives as the `skill` object of a `skills/get` result, which SEP-2640 (the Final Skills Extension, created 2026-04-23) equates with a `skills/list` entry. The SEP's sample response marks the result `"resultType": "complete"` and describes each file with a URI, a SHA-256 digest and a size:

```json
{
  "uri": "skill://pdf-processing/references/FORMS.md",
  "digest": "sha256:e6f7a8b9...",
  "size": 18433
}
```